A telescope shop's developer has one Claude API request in mind that would do two jobs for beginners: return the IDs of suitable telescopes and explain the choice in sentences backed by the shop's buying guide.

Each job matches an output guardrail for a non-promptable offering, one whose product enforces limits on what end customers can send or see. Structured outputs have Claude return values, such as product IDs, that the shop's code looks up. Citations let the shop check a written reply against its own content before showing it. The two features can't be used together in a single request, so the design won't work as drawn.

For any given request, the developer picks one. If shoppers should see catalog data, use structured outputs, with no open text field, since such a field isn't a limit. If they should see sentences, answer from the guide and check with citations.